Building a change log for her team, Amara wants to record each Plugin setting her script removes. Her parser looks for an `id` field in the reply and finds none.

The Remove Plugin Installation Setting endpoint in the Claude Enterprise Plugins API (`DELETE /v1/organizations/plugins/{plugin_id}/installation_settings/{target}`) confirms success with a `BetaDeletedPluginInstallationSetting` object. It identifies what was removed by naming the Plugin and the target in place of an ID. The object has three fields: `type`, which is always `plugin_installation_setting_deleted`; `plugin_id`, the Plugin's ID; and `target`, which says whose setting was removed. A 200 response for an organization-wide removal reads:

```json
{
  "plugin_id": "plugin_01JyHfbRkZvD1gW7oTqXc3Ne",
  "target": {
    "type": "organization"
  },
  "type": "plugin_installation_setting_deleted"
}
```

Amara can key each log entry on `plugin_id` together with `target`.